**Which person sent a turn in a remote session**

On an agent-owned remote session, the Claude Compliance API transcript can name the human account behind an individual turn. User-owned sessions behave differently: the identifier is frequently null, and that absence is not evidence that the session's `user` was the sender. A reader who fills the gap with the session owner would be making an attribution that the API does not make. The field carrying this account identifier in the remote session messages response is `sent_by_user_id`.